**Preserving what an LBO template already contains**

Formulas that already work in a leveraged buyout template are to stay in place unless the user specifically asks for a change, since some templates arrive partly completed. Visual markers deserve the same care: shading, borders and color coding often distinguish cells meant for typed inputs from cells meant for formulas, and Claude is told to honor them. Both instructions belong to the template analysis phase of lbo-model, a skill Anthropic ships in the model-builder agent plugin within its financial-services repository on GitHub.